The tres-asset-balance-validation skill, in the TRES Finance plugin for Claude Code, processes each DeFi position returned by the TRES query `getStatelessWalletsPositions` by grouping its `children` by symbol and summing the amounts. One token can appear more than once, such as supply plus unclaimed rewards in QuickSwap or Uniswap V4. String amounts are converted with `float()`, and `displayName` identifies the protocol and token composition.

```python
def aggregate_children(children):
    agg = {}
    for c in children:
        sym = c['symbol']
        amt = float(c['amount']) if isinstance(c['amount'], str) else c['amount']
        if sym not in agg:
            agg[sym] = {'amount': 0, 'assetIdentifier': c.get('assetIdentifier', '')}
        agg[sym]['amount'] += amt
    return agg
```